To see from within Claude how a business shows up in AI search results and on traditional map platforms, a user can connect Claude to a Local Falcon account. The connection runs through an MCP server that serves the Local Falcon AI Visibility and local SEO platform. In the Claude marketplace, that server is listed as a plugin under the name Local Falcon.